**The 150-second client assertion**

An assertion that expires 150 seconds after its `iat`, and whose `aud` is the authorization server's issuer URL, authenticates a self-hosted Claude Managed Agents deployment as a client when it trades workload authorization grants for tokens. This applies only if the server requires a client. Each `jti` works once, the JWT bearer grant type is the only one permitted, and the client ID must differ from the deployment's issuer URL. The registration uses the deployment's key set with `private_key_jwt`.